Local edits can take effect inside a session even though they never get uploaded. Say an agent in a self-hosted Claude Managed Agents sandbox uses `bash` to append a line to a product list under `/mnt/memory/`. Tool calls later in that session read the longer list, up to the moment the Anthropic-hosted store changes that memory again. This is how `read_only` works on a memory store: upload protection without local immutability.